Rubric criteria for a Claude Managed Agents outcome (beta) should be explicit and gradeable. A rubric is the markdown document against which a grader scores the agent's artifact, and the grader handles each criterion independently. "The CSV contains a price column with numeric values" is a criterion it can score well. "The data looks good" is vague, and vague criteria lead to noisy evaluations.